`update_cli_version.py <version>` is a release script in the `scripts/` directory of claude-agent-sdk-python, and the repository's verify skill says the whole surface of the version validator is reachable through it. Given a concrete version, it writes the file. Given `latest`/`stable`, `v2.1.207`, `next`, `2.1` or a quote-breakout string, it exits 1 with a message distinct to that case and leaves the file untouched.